Running two full curricula against each other is something a student enrolled in a commercial prep course should avoid; one of them should serve as primary. That advice comes from the claude-for-legal law-student study-plan skill, published by Anthropic on GitHub, which says that the plan it builds can act as a supplement to such a course.